**Cheap tokens are cheap, so handing subtasks to a small model must lower my Claude API bill, right?**

Not if the strong model stays in charge and has to consume that help. Cheap-model tokens save money by substitution, where the cheap model does the work instead of the strong one. They never save money by addition, where a cheap helper runs alongside a strong lead model. The lead's own usage explains why: a strong lead pays roughly an order of magnitude in its own tokens to consume cheap help. That figure reflects measured behavior on representative benchmark evals, so re-measure it on your own eval. When you review a proposed design, ask whether the small model replaces the strong one for that work or only joins it.